An AI assistant answering a legal question may need a provision with its citation, in the wording that applied on a particular date. One plugin in the Claude marketplace describes itself as providing this for official EU law and for national law, promising "cited provisions as in force on any date." That plugin is VeriActa, and its marketplace page is claude.com/marketplace/plugins/veriacta.